Developers who want to trigger a conversation summary themselves in Microsoft Foundry have seventeen Claude models to choose from when Foundry is hosted on Anthropic. Six are Opus (5.6, 5.5, 5, 4.8, 4.7, 4.6), four are Sonnet (5.6, 5.5, 5, 4.6), three are Fable (5.2, 5.1, 5), three are Mythos (5.2, 5.1, 5), and one is Haiku 5.5. They request the summary with the Messages API's `compaction` parameter, a beta feature known as on-demand compaction.